Testing in the Simulator leaves a Swift developer without App Attest, which does not function there, so calls to Claude through Apple's Foundation Models framework need another credential during development. The Claude Console issues it: a Developer API key, limited in scope to a single workspace. Claude for Foundation Models (beta) requires such a key whenever development happens without App Attest.